Five dollars is written `"500"` and a dollar twenty-five is written `"125"` when capping a session's spending in the Claude Managed Agents beta. Two conventions explain those values. The unit is the whole US cent, not the dollar, so `"5"` would allow only five cents. The quotation marks are there because the figure travels as a string, which rules out floating-point rounding. The field that follows both conventions is `max_list_cost.amount` in the session's `budget` object.